Devi set up a nightly scheduled task in the Code part of Claude Desktop that launched her web app's dev server in the Browser preview. After an update in August 2026, the overnight run no longer started the server.

This was an intended change. Claude Desktop v1.28929.0 (2026-08-11) removed the ability of scheduled-task runs and other unattended sessions to start dev servers in the Browser preview. For other sessions, that release changed approval so that each distinct dev server command is approved once, not at every start.

Five days earlier, v1.26832.0 (2026-08-06) had been stricter about prompts: it removed the "Always allow" option, every new server start asked for approval, and a crashed server asked again where it used to restart silently. Devi should start the server from a session she attends and approve its command there.